**The Keycloak tests use a dedicated test agent, so our other self-hosted Claude Managed Agents can keep working while I run them, right?**

That holds for only one of the four test changes. Removing a role touches just the test agent's user. The other three can stop any agent: changing the MCP server's URL in every scope's mapper, changing the **Custom audience mapping** value on the deployment's client, and replacing the claim name in the `jwt-claim-enforcer` executor. Those settings aren't specific to the test agent's user.

So when you repeat the tests after an upgrade, pick a time when no agent works. Undo each change right after its test call, and check that the same call succeeds again in a new session.